The operations team at a ski resort wants its monitoring dashboard to label failed attempts to save the secrets that Claude uses for the lift-ticket system. The developer assumes that every such failure is a bad request, yet other statuses keep appearing in the logs.

Those secrets are Bundle credentials in the Claude Tag API, a beta for Claude Enterprise organizations only. A Bundle holds instructions, repositories, plugins, credentials and domain entries. Credential errors arrive under three statuses:

* `409` goes with `credential_already_exists` and `credential_host_in_use`.
* `503` goes with `create_outcome_unknown`, meaning the API couldn't confirm that it added the credential. Resending the request adds no duplicate.
* `400` goes with all the other credential codes, such as `credential_read_only` and `credential_auth_required`.

Because two of these statuses cover several causes, the dashboard should also show `error.details.error_code` when the response holds it.